A paralegal wants to know what Claude could actually pull up about a single posted letter: the words in it, a copy of the document, a picture of the outside, a record of what has happened to it.

LZ Virtual Mail, the Claude Marketplace listing for LegalZoom Virtual Mail's digitized postal mail, names its tools, and these are among the ones for retrieving mail items:

- `list_mail_items`
- `get_mail_item`
- `get_mail_item_text`
- `get_mail_item_pdf_url`
- `get_mail_item_envelope_image_url`
- `get_mail_item_history`

The names line up with his wish list, covering an item's text, a PDF URL, an envelope image URL and its history, alongside listing items and getting one. They fit the listing's stated abilities to find mail and to read and summarize scanned mail. He would need a LegalZoom Virtual Mail account to use them.